**Right arrow in slide XML: which elements control position, size, fill and outline?**

In the pitch-deck skill's PowerPoint XML Reference (anthropics/financial-services), the arrow is a `<p:sp>` shape whose `<p:cNvPr>` gives its id and name. Inside `<p:spPr>`, `<a:xfrm>` holds `<a:off>` for position and `<a:ext>` for size, both in EMUs. `<a:prstGeom prst="rightArrow">` picks the geometry, `<a:solidFill>` sets the fill color, and `<a:noFill/>` within `<a:ln>` removes the outline.

```xml
<p:sp>
  <p:nvSpPr>
    <p:cNvPr id="10" name="Arrow Right"/>
    <p:cNvSpPr/>
    <p:nvPr/>
  </p:nvSpPr>
  <p:spPr>
    <a:xfrm>
      <a:off x="3000000" y="2500000"/>
      <a:ext cx="500000" cy="300000"/>
    </a:xfrm>
    <a:prstGeom prst="rightArrow">
      <a:avLst/>
    </a:prstGeom>
    <a:solidFill>
      <a:srgbClr val="E67E22"/>
    </a:solidFill>
    <a:ln>
      <a:noFill/>
    </a:ln>
  </p:spPr>
</p:sp>
```

`E67E22` is a placeholder color. The reference forbids initial shape creation in direct XML because shape IDs can collide, so apply this pattern when adjusting an existing arrow.